`commonroom_list_action_logs` is read with the `runId` after an enrollment in the Common Room plugin's compose-outreach skill. Claude uses it to report each contact's outcome as succeeded, failed (with the reason) or pending. The skill tells Claude not to retry automatically, since a repeat starts a new run and can enroll contacts twice. Claude instead offers to rerun only the failed contacts, and does so after the seller agrees.